Claude Code plugins, installable bundles of customizations, help standardize Claude Code environments around a set of shared best practices, according to Anthropic. One use case it lists is enforcing standards: engineering leaders can ensure that specific hooks, which customize Claude Code's behavior at key points in its workflow, run for code reviews or testing workflows. Another is supporting users: open source maintainers, for example, can provide slash commands (custom shortcuts) that help developers use their packages correctly.